**Leftover stop sequence from a plain-text prompt**

*We migrated an endpoint to Claude JSON outputs and forgot that it still sets "END" as a stop sequence. What does that do now that a schema is in play?*

The effect depends on where the text shows up. A stop sequence ends the JSON early only at a place where your schema allows that text, such as inside a string. If Claude writes "END" within a string value, the JSON can finish there, unfinished. In any other place, the text counts as output that doesn't match the schema.

In Claude structured outputs, JSON output is safe to parse only when `stop_reason` is `end_turn`, so keep that check in place whether or not you retain the stop sequence.